`anthropic.MessageNewParams` does not fit the `Params` field of a request in Claude's Message Batches API when using the Anthropic Go SDK. That field takes a separate type, `anthropic.MessageBatchNewParamsRequestParams`. Most of the fields are the same in both types, so `Model`, `MaxTokens` and `Messages` are written in the familiar way under the batch type's name.

```go
Params: anthropic.MessageBatchNewParamsRequestParams{
    Model:     "claude-opus-5-6",
    MaxTokens: 16000,
    Messages: []anthropic.MessageParam{
        anthropic.NewUserMessage(anthropic.NewTextBlock("Summarize climate change impacts")),
    },
},
```